**My remote MCP server returns `200` with a `WWW-Authenticate` header to unauthenticated calls. Claude never starts sign-in. Why?**

The status code is the problem. Claude doesn't honor a `WWW-Authenticate` header on a `200` response, so a `401` is required to begin OAuth discovery. Answer unauthenticated requests like this:

```http
HTTP/1.1 401 Unauthorized
WWW-Authenticate: Bearer resource_metadata="https://mcp.example.com/.well-known/oauth-protected-resource"
```

The `resource_metadata` value points at your protected resource metadata, the RFC 9728 document that names your authorization server. Claude reads it to learn where the user should sign in. The same rule holds in claude.ai, Claude Desktop, Claude mobile, Claude Code, and Cowork, which share one authentication infrastructure for connectors.